**I keep both a saved profile and federation variables on one machine. How do I know which a bare `new Client()` picks in PHP?**

In Anthropic PHP SDK v1, a client built with no credential uses the first of these that is set:

1. `ANTHROPIC_API_KEY`
2. `ANTHROPIC_AUTH_TOKEN`
3. The profile named by `ANTHROPIC_PROFILE`
4. The workload identity federation variables
5. The active profile on disk: the one that the `active_config` file names, otherwise `default`

So federation beats the active profile, which reverses the order of earlier versions. Naming your profile in `ANTHROPIC_PROFILE` puts it ahead of federation. Get the name right: a missing or invalid profile there used to be skipped, and now `new Client()` throws `Anthropic\Core\Exceptions\AnthropicException`.